"Standing consent" is the permission that applies while a system message confirms orchestration mode is on, in Anthropic's example of that mode (Claude API, Python SDK). The description of the custom `Workflow` tool instructs `claude-opus-5-6`:

```text
Author and run a workflow for every substantive task by default, and lean toward verifying findings adversarially. Work solo only on conversational turns or trivial mechanical edits.
```

A workflow here means subtasks run as parallel agents. That multiplies token usage, so the mode is best reserved for work that justifies the cost.